**A search tool that needs tidier arguments**

Say an app's search tool wants its query lowercased and a missing limit filled in. The cleaned version is for running the search and nothing else. If it replaced the original in the stored conversation, the Claude API's preserved thinking check, which compares the history ahead of each replayed `thinking` block, would see an edit. What travels back in later requests has to be the `tool_use.input` just as the API returned it.